**We've used Terraform for years, and my understanding is that the Anthropic provider's RBAC group data source shows which roles a group has but that the attaching happens somewhere else. Correct?**

Yes. The `anthropic_beta_rbac_group` data source in the Anthropic Terraform provider has a `role_ids` attribute, a List of String, which contains the IDs of the RBAC (role-based access control) Roles attached to the RBAC Group. Role attachment is managed in the admin settings and is read-only on this API. You can read the list from Terraform, but adding a role to the group or removing one is done in the admin settings.